triage-nda, a skill in Anthropic's Legal plugin on GitHub (anthropics/knowledge-work-plugins), has a fallback for organizations that have configured no NDA playbook of screening criteria. Claude is told to proceed with reasonable market-standard defaults and to note clearly that defaults are in use. The defaults include mutual obligations unless the organization is only disclosing; a term of 2-3 years, or up to 5 years for trade secrets; no non-solicitation or non-compete provisions; no residuals clause, or a narrowly scoped one if present; and governing law in a reasonable commercial jurisdiction.